Priya sells software to mid-sized firms, and she noticed that a longtime supporter at one customer now shows a different job title. She wants to know whether he has actually left for another employer. The watchlist skill in the partner-built Common Room plugin (anthropics/knowledge-work-plugins) answers this from job-change data. It queries the seller's champions, such as contacts tagged "Champion", using `memberJobChangedAt`, and requests `previousCompany`, `currentCompany` and `jobChangeDate`, which aren't returned by default. `previousCompany` gives the old company and `currentCompany` gives the new one. For each move the skill keeps the name, previous company, new company and domain, new title, and `jobChangeDate`. It tells Claude never to infer a move from a title alone, so a changed title does not put Priya's contact in the list of moves unless the job-change results show one.